**What payload does the activate call expect for a customer-owned storage bucket on Google Cloud? Do I resend the bucket name and region?**

There's no payload. In Enterprise Frontier Safeguards (beta), the Admin API's activate request has no body; it needs only the ID of the External Storage, Anthropic's record of your Google Cloud Storage bucket. It asks Anthropic to check your setup. In Python:

```python
client = anthropic.Anthropic()

storage = client.beta.organization.external_storage.activate(
    "estrg_01SDCCSbTxrXDpWc1phhtcfK"
)

print(f"status: {storage.status.type}")
```

When every check passes, this prints `status: available`. An admin who prefers the Claude Console can click **Test setup**, which sends the same request. After a Terraform apply, give the grants 10 minutes to take effect before doing either.